A support technician is closing tickets for the migration from a cloud provider to Claude Enterprise. Several users' entries show that nothing was copied, and she wants to know whether that is harmless before she closes them.

In `history-import-status.json`, written per user by Claude Desktop 4.16336.0 and later, the states `nothing_to_copy` and `unknown` come with a `reason`. Claude (third-party) here means the app on the cloud provider.

- `no_third_party_profile`: the user account has no Claude (third-party) chats or sessions folder.
- `third_party_profile_removed`: that folder was removed after the migration began.
- `third_party_profile_not_recognized`: Claude can't confirm that the folder belongs to Claude (third-party).
- `no_third_party_sessions`: the folder contains no chats or sessions that Claude offers to migrate.
- `import_record_unreadable`: the reason given with `unknown`, a state to raise with the Anthropic account team.